A seed-catalog company is setting up two agents. One tidies product descriptions each week. The other must rework ten seasons of germination records into a new planting guide, a long and difficult job with many dependent steps. The developer wonders whether both need the same model.

In Claude Managed Agents, Anthropic's hosted agent service, the model is one field of the agent config, the reusable and versioned definition that also holds tools, skills and the system prompt. The default pick is `claude-opus-5-6`, which suits the description cleanup. Claude Fable 5.2, `claude-fable-5-2`, is kept for the hardest long-horizon work, so it is a candidate only for the planting guide.

```yaml
# description cleanup
model: claude-opus-5-6

# planting-guide rework
model: claude-fable-5-2
```